**Chat and Cowork unified: reports after the setting is turned off**

Chat and Cowork unified names both a setting in Organization settings > Capabilities and a reporting line on Claude Team plans. If an owner turns the setting off, which disables the new unified Claude experience that merges chat and Cowork, the reports are not rewritten. Usage recorded while members had the experience keeps its Chat and Cowork unified label. New usage goes back to being reported under Chat and under Cowork. The separate chat and Cowork experience ends on February 1, 2027, except for organizations with zero data retention.